The sandbox in Claude Managed Agents, Anthropic's suite of APIs for building and deploying agents, is "really important if you want coding use cases," according to Notion product manager Eric Liu. He also called the GitHub endpoint in Managed Agents really useful. Part of Notion's flow lets users connect their GitHub account, and through that connection they can pull in their repos and then run the code.